**I assumed a fallback credit token is one-shot, like most tokens. If my first retry fails, is it gone?**

Usually it isn't. A fallback credit token (beta), which a refused Claude request can return so that you can retry on another model, may be used any number of times during its lifetime. The exception is a token from a message thread, which allows 1 use. Two more limits apply: the token lives for 5 minutes from the refusal, and on the Claude API it's scoped to the organization and workspace that received the refusal. Going past a limit produces either a 400 error or an outcome reason: `expired` for lifetime or uses, and `wrong_organization` or `wrong_workspace` for scope.